A designer and a developer are reviewing a wedding-speech helper built on Claude. The designer has heard that models chop text into little pieces and can't find those pieces anywhere: the best man types a few memories, and ordinary paragraphs come back.

Those pieces are tokens, the smallest units of a language model, which can be words, subwords, characters, or even bytes. They are typically hidden from anyone who interacts with a model at the "text" level, as the helper's users do. Underneath, the characters given to Claude are still encoded into a series of tokens for processing. Tokens become relevant when someone examines the model's exact inputs and outputs. That is the developer's position when checking precisely how large a prompt is. For that check, Claude Platform offers token counting, which should be used with the model that the helper will run.